**Connecting a vault lookup to a Claude API command**

A secret stored in a secret manager can reach the `ant` CLI (v2.0.0) without being written as a flag value: send the manager's output through a pipe. One limit comes with this approach. The pipe is consumed entirely as the credential, which leaves flags as the place to specify a request body.

```bash
op read op://vault/anthropic/api-key | ant --api-key-stdin models list
```

Use `--api-key-stdin` when the secret is an API key and `--auth-token-stdin` when it is an authentication token.